A cleanup script that gets cut off as Claude Code exits has probably run past 1.5 seconds. The same short limit holds when `/clear` wipes a session and when interactive `/resume` moves to another one. That figure is the default timeout for `SessionEnd` hooks, the hooks Claude Code fires at the end of a session. Longer work needs a per-hook `timeout` or an override in `CLAUDE_CODE_SESSIONEND_HOOKS_TIMEOUT_MS`.